**Code review: bootstrap settings for Claude Desktop on 3P**

This change configures Claude Desktop on a third-party (3P) deployment to fetch its settings from a bootstrap server. The device-side settings, shown as JSON:

```json
{
  "bootstrapUrl": "https://svc:secret@config.example.com/claude",
  "bootstrapOidc": { "issuer": "https://idp.example.com" }
}
```

The author also added this to the server's response:

```json
{ "bootstrapHeaders": { "Authorization": "Bearer …" } }
```

**Credentials in the URL.** Please remove `svc:secret@`. The `bootstrapHeaders` key ("Bootstrap request headers", since 1.32885.1) exists for this purpose. Its name-to-value pairs go out on every bootstrap config fetch, and the values are masked in diagnostics and telemetry.

**Headers in the wrong place.** Returning `bootstrapHeaders` from the server does nothing, because the key is labeled MDM only. Claude Desktop ignores such keys in a bootstrap response and accepts them only from an MDM profile or the local configuration file. A key whose description says "MDM profile only" is stricter still and rules out the local file too.

**Missing required field.** `bootstrapOidc` has no `clientId`, which is marked required. An object or list entry without a required field is invalid. Depending on the key, Claude Desktop drops that entry alone, treats the key as unset, or substitutes a restrictive value. Add the client ID or delete the object.

**Where the headers travel.** Once the headers are on the device, check `allowedPluginMarketplaces`. If a plugin marketplace sits on the bootstrap server's own origin and its entry sets `credentialKind: "inferenceCredential"`, it receives the headers from `bootstrapHeaders` as well, along with any from `bootstrapHeadersHelper`.